In a Claude API cost review, the model swap belongs at the end of the sequence. Free wins come first: prompt caching, input and output token hygiene, loop hygiene and batch processing, which lower spend without lowering quality. Effort and budget tuning follow. Changing the model waits because it sets the ceiling on intelligence, and without an eval it is the riskiest change available. A project that has an eval is the exception: its cost hillclimb, which tests one change at a time, can explore model and effort together early.